# Review questions: Claude Code 2.1.353 (December 18, 2026)

Answer each question, then compare with the line beneath it.

**1. What status did skills from MCP (Model Context Protocol) servers reach in this release?**
They became generally available.

**2. A cloud session in Claude Code on the web connects to a server that supports only DSA. What is the deadline?**
Such connections were deprecated and end on or after January 4, 2027, so the server must be updated by then. The same holds for a server that supports only the original Diffie-Hellman.

**3. Why might Code Review say nothing about a type error in a pull request?**
It was changed to stop searching for errors that a compiler or type checker would catch. Its comments concentrate on bugs that appear at run time.

**4. In which sessions can a workflow continue by itself after a restart?**
Cloud sessions and Remote Control sessions. A resumed workflow also stopped rerunning agents that had finished out of order.

**5. Where was auto-compact improved, and how?**
On Bedrock, Vertex and Foundry, and with telemetry off. It no longer begins too late with code or non-English text, and messages sent while it runs are read by Claude right after.

**6. A scheduled task in Claude Code on the web starts and fails three times in a row. How many notifications are typical?**
Usually one, until a run works again. Notifications for failed runs don't cover usage limits.